SWE-bench Pro problem counts in Anthropic's Claude cost measurements come in three sizes:

- **482:** the subset selected for compatibility with Anthropic's evaluation harness.
- **478:** what remains when grading containers reach only internal package mirrors. One problem's test needs a live website, and three reference solutions fail there.
- **463:** what remains after removing 15 more problems whose reference solution fails without network access. Claude Fable 5.2 comparisons use this count.